A home-renovation advisor moves from a planning phase to a purchasing phase, with a new system prompt and a set of ordering tools. The developer wants to swap these in mid-conversation on claude-sonnet-5-5 without sending thinking blocks that have become invalid.

After Claude API compaction (beta, header `compact-2026-09-04`), a request may use a different `system`, different `tools`, or another model that supports on-demand compaction. The API still accepts the compaction block. The risk lies with kept turns, the turns that follow the block: on models with preserved thinking, the change can invalidate their thinking.

The safe order has two steps. First she compacts the whole conversation under the planning setup, leaving nothing out, so no turns are kept. Then she sends the next request with the block, the purchasing prompt in `system` and the ordering tools in `tools`. No kept thinking exists for the change to break.